**I mentioned @Claude like the disconnect notice told me to, and the notice just came back. Now what?**

A repeat means the problem hasn't cleared yet. Wait a few minutes, then mention `@Claude` in the same Slack thread again.

Claude Tag posts this notice, which starts with "I got disconnected partway through and may not have finished" or "I lost my connection", when the sandbox machine running the thread's session stops partway through a turn. The thread's conversation remains intact, along with work Claude pushed to a branch, opened as a pull request, or posted in the thread. When a retry goes through, Claude runs the interrupted step again, so review earlier files and drafts for anything that needs redoing.